An application with a backlog of requests for one agent can hand them all to a Claude Managed Agents session without pausing for answers. The first message sent is the first processed, and this holds whether the session is busy (`running`) or at rest (`idle`). Before relying on this message queue, check why the session last stopped. If it is waiting on the client with `stop_reason: requires_action`, or has paused at its budget with `budget_reached`, it takes nothing but settle events. The one carve-out is that a session with async tools does not reject a `user.message` at `requires_action`.